**One of my Zoom App ideas needs everyone in the meeting to share the same state, and another needs no interface at all. What do I use for each?**

These map to two types in the In-Meeting Apps guide of the Zoom plugin, found in Anthropic's knowledge-work-plugins repository. The first idea is a Collaborate app, which the guide describes as a shared-state app. Its key APIs are `startCollaborate`, `connect` and `postMessage`. The second idea is a background app, a Zoom App that runs without visible UI. For that type the guide names no specific SDK methods and lists events and REST API calls as what it relies on.